The experimental setup behind Anthropic's elapsed-time results, which tested a time-matters sentence plus a clock like `[elapsed 252s]`, was run on September 24, 2026. Every configuration called Claude Opus 5.5 on the Claude API with the default adaptive thinking, the production safety classifiers turned on, and `max_tokens` set to 128,000 with streaming. Most configurations used `medium` effort, which is Claude Opus 5.5's default. The clock in these runs began counting at the first token of the first response, not when the task started.